An infrastructure engineer hears a proposal to have an AI model write summaries for every file in her company's very large repository. A pilot on a few thousand files does not convince her. She wants evidence that someone has run this kind of job at far greater volume.

Scribd, Inc. provides a published data point. According to Anthropic's case study, the company scaled its Claude-based metadata generation to process over 100 million documents. The metadata was descriptive information, such as descriptions, for user-uploaded content on Scribd and Slideshare, platforms holding hundreds of millions of documents and more. Volume figured in the choice of model. John Strenio, a Data Scientist at Scribd, said a big factor was “the ability to perform a large volume of inference in a very short amount of time.” The case study does not name the Claude model version.